**The `speed` field in self-hosted Claude Managed Agents**

`speed` (`Speed` in the C# and Go SDKs) is the agent field that requests fast mode when its value is `"fast"`. On a self-hosted Claude Managed Agents server, set it only when two conditions hold together: the server accepts fast mode for the agent's model, and the inference provider (the service answering model calls) serves that model in fast mode. Omit it otherwise. When the provider does not serve fast mode for the model, saving the agent can succeed while its turns can fail.